**Attaching a command or prompt to an event**

Command objects and prompt objects are not placed directly under a Claude Code event name in the examples of the hook-development skill from plugin-dev. They go in a `hooks` array, which sits next to a `matcher` in one entry of the event's own array:

```json
"PostToolUse": [
  {
    "matcher": "Edit",
    "hooks": [
      {
        "type": "prompt",
        "prompt": "Analyze edit result for potential issues: syntax errors, security vulnerabilities, breaking changes. Provide feedback."
      }
    ]
  }
]
```

Other `matcher` values in those examples are "*", "Write|Edit" and "Write".